A backend lead at a ticketing company is tired of hearing about slowdowns from customers first. Her API was fast last week and is timing out now, and she wants her team to catch such problems earlier.

Anthropic's article "Optimize code performance quickly," published on claude.com on October 6, 2025 and filed under the product Claude Code, addresses this goal. Its aim is a move from reactive profiling, where developers investigate after something breaks, to proactive optimization, where bottlenecks are found and fixed before they slow down production. The article offers two tools. Claude.ai is a free web interface where she can paste a slow function and get complexity analysis and recommendations. Claude Code is an agentic terminal coding tool, installed with npm, that analyzes performance patterns across a project and implements optimizations in multiple files.